A setup document that exists only as a saved file has not been read by the person it was written for, and it has not passed the outbound checks that live in the reply. For that reason, Claude is told to put each such document in the reply in full when it runs the `onboarding` skill of the Claude for Manufacturing plugin, published in anthropics/claude-plugins-official on GitHub. An extra copy on disk is permitted if it is Word or Excel; `.txt` is ruled out, and a file can never replace the printed reply.